**We spent heavily this month on Claude Platform on AWS and now every call returns 429. Our backoff has been retrying for hours. Why doesn't it clear?**

You may have hit your usage tier's monthly spend cap. The Start, Build, and Scale tiers each have one, and once your organization's usage for the calendar month reaches it, API requests fail with HTTP 429.

Backoff can't fix that case. Retries keep failing until 00:00 UTC on the first day of the next month, or until your organization moves to a higher tier. To get access back earlier, or to have a larger cap, request a higher tier. Admins can do this with **Request higher limits** on the Claude Console's **Rate limits** page.